**Claude Enterprise and Claude Platform on AWS in AWS Marketplace**

Claude Enterprise and Claude Platform on AWS are both available on AWS Marketplace. Claude Platform on AWS is the Claude API with AWS billing. According to Anthropic, neither product is authorized under FedRAMP, the certification for cloud services. The sales channel has no effect on that status: a purchase made through AWS Marketplace leaves a product's authorization exactly as it was.